**Q: What do I need in place before starting with the Zoom Meeting SDK on Linux?**

The Linux guide in the partner-built Zoom plugin for Claude lists four prerequisites for the Zoom Meeting SDK for Linux:

- A Zoom app with Meeting SDK credentials, meaning a Client ID and Secret.
- Docker, which the guide recommends, or a Linux environment running Ubuntu 22+ or CentOS 8/9.
- A C++ development toolchain: cmake, gcc and g++.
- The libraries GLib 2.0, libcurl and pthread.

Authentication uses a JWT token, and for help generating one the guide points to the plugin's `zoom-oauth` skill. Docker is a recommendation rather than a requirement, so a supported Ubuntu or CentOS machine is also acceptable.